With no control group, a verdict on whether a Common Room play (a segment reps work from) paid off cannot be reduced to yes or no. What Claude can report is the strength of the evidence, thin or strong, along with the additions that would make it firmer. A second month of data, a comparable play and matches at the contact level are the examples given. This guidance is part of roi-attribution, the Common Room plugin skill for tying rep activity to Salesforce outcomes.